**Checklist: organization-level conditions to confirm before evaluating Claude Fable 5.2**

Some limits on Claude Fable 5.2 (`claude-fable-5-2`) come from how an organization is set up, and no change to the request body removes them. Go through these before building an eval on Claude Platform.

1. **A baseline exists.** Claude Fable 5.2 is the current Fable and the most capable Anthropic model open to all customers, aimed at demanding reasoning and long-horizon agentic work. Most workloads should nevertheless begin on Claude Opus 5.6 and move up when evals at higher effort still fall short.

2. **Data retention is compatible.** Claude Fable 5.2 is a Covered Model, and it requires 30-day data retention. An organization on zero data retention (ZDR) receives `400 invalid_request_error`.

3. **An older Fable is not treated as the workaround.** Claude Fable 5.1 is also a Covered Model with the 30-day requirement, and it allows ZDR only when Anthropic has expressly authorized it. ZDR organizations otherwise get the same `400 invalid_request_error`, just as they do on Claude Fable 5.

4. **Structured outputs are usable.** In a CMEK organization, structured outputs are not available on Claude Fable 5.2. An eval that depends on them cannot run there as designed.

5. **The plan does not count on Priority Tier.** Neither Claude Fable 5.2 nor Claude Fable 5.1 has it.

6. **The right rate limit was checked.** Claude Fable 5.1 and Claude Fable 5 share a rate-limit pool. Claude Fable 5.2 has a separate limit, so usage on those two models does not draw on it.